Tomás works in a repository that uses pnpm. On Monday, Claude Code ran an npm command and he corrected it in chat. On Wednesday, in a fresh conversation, the same thing happened. He has started keeping a sticky note of reminders to type at the start of each session.

Those reminders belong in CLAUDE.md. In Claude Code, CLAUDE.md is persistent context that loads in every conversation, which makes it the place for project conventions and "always do X" rules. The trigger for adding an entry is exactly what Tomás hit: Claude getting a convention or command wrong twice. He writes:

```markdown
Use pnpm, not npm. Run tests before committing.
```

Because CLAUDE.md is loaded each time, Claude sees both rules in every session without Tomás retyping them.